Tool call skipping in Resumable Messages, a beta feature of the Claude API (header `resumption-2026-10-08`), has a two-part test. First, the call has no result. Second, it is positioned before a `fallback` block, the marker of another model taking over a refused turn, inside the same `assistant` message. A call that meets both conditions is skipped by the API. If its block is complete, the application still sends it back as received, and it doesn't execute the call.